**What a Claude Enterprise organization can learn about each project**

A project's identity comes in `project_id`, `project_name`, `project_status` and `created_at`, with its creator in `created_by` (`email_address`, `user_id`, and `type` set to `user_actor`). Activity is counted in `message_count`, `distinct_session_count` and `distinct_user_count`. Money appears in `attributed_list_price`, `estimated_overage_spend` and `currency`, neither amount being a billing number. Four fields are optional: `product`, `rbac_group_id`, `rbac_group_name` and `user_id`. These rows fill the `data` array, beside the `next_page` cursor, in the 200 JSON response of the Claude API's beta Get Project Usage endpoint, `GET /v1/organizations/analytics/projects`, which requires the `read:analytics` scope.